A developer of a photo-captioning service is preparing a slide for coworkers titled "Everything sits under our key." A colleague asks what happens if the law obliges Anthropic to keep something.

The slide needs an exception. With customer-managed encryption keys (CMEK) on Claude Platform, Anthropic may still preserve specific records under Anthropic-managed encryption where it is required by law to retain them. An example is material reported to NCMEC under 18 U.S.C. § 2258A. This is one of three narrow cases. The others are exigent risk of serious harm and violations of Section D.4 of Anthropic's Commercial Terms of Service, or equivalent terms in another applicable agreement with Anthropic.

The revised slide lists all three cases and adds that each instance of preservation generates a Compliance API Activity Feed event with a reason code conveying its purpose.